Three messages arrive within an hour for a new hire on a design tool's help desk. One customer says exporting worked last week and fails today. Another wants exports grouped differently. A third asks how to export at all. The new hire cannot tell which labels fit.

Anthropic's customer-support plugin includes a ticket-triage skill that maps customer phrasing to categories. "It used to work and now it doesn't" is a Bug. "I want it to work differently" is a Feature request. "How do I make it work?" is a How-to. The three messages fall into those categories in that order.

Some wording matches none of these cleanly. For those cases the skill tells Claude to lean toward Bug, on the reasoning that it is better to investigate than to dismiss.